**Setting up case work through the Taktile connector**

A team lead is organising a new group that will review applications by hand. He needs a queue for the work and a standard template, and his reviewers need to open cases, leave notes and mark tasks as finished. The company uses Taktile, and he would like to do this from Claude.

The Taktile connector for Claude includes tools for Taktile's Case Management, each prefixed `case_management__`. For his setup, the names that match are:

```
case_management__create_queue
case_management__create_template
case_management__create_template_version
```

For the reviewers' daily work, the matching names are:

```
case_management__create_case
case_management__get_case
case_management__add_case_comment
case_management__complete_case_task
```

These seven are among the connector's Case Management tools. They sit alongside the marketplace listing's summary that a user can "Look up and update cases in Case Management." Creating a template and creating a template version are separate tools.